A logistics startup runs an agent that replans freight routes over many hours, weighing dozens of constraints and carrying a plan across hundreds of steps. The developer wants a model designed for that kind of sustained work and needs a price to put in the budget.

Claude Fable 5.2 and Claude Mythos 5.2, both launched on November 9, 2026, are built for demanding reasoning and long-horizon agentic work. Their model IDs are `claude-fable-5-2` and `claude-mythos-5-2`. The two share one price: $8 USD per million tokens (MTok) of input and $40 USD per MTok of output. A planning run that consumes 2 MTok of input and produces 0.5 MTok of output comes to $16 plus $20, or $36, at those rates.

Claude Mythos 5.2 is limited to organizations verified through Anthropic's verification programs, so an unverified startup would choose `claude-fable-5-2`.